Before letting her deal team rely on an AI-drafted review of a target's customer economics, a vice president at a private equity firm wants to know what order the work happens in, so she can check each stage. The unit-economics skill in the private-equity plugin of Anthropic's anthropics/financial-services repository follows five steps.

First, Claude identifies the business model, which tailors everything after it. Second, it computes core metrics on revenue quality, customer economics, retention, cohorts and margins. Third, it benchmarks those metrics against thresholds such as the Rule of 40 (growth rate plus EBITDA margin above 40%). Fourth, it synthesizes them into a revenue quality score. Fifth, it produces the output: an Excel workbook, a summary slide, and red flags with areas for further diligence.